Anyone debugging the Slack × Claude Managed Agents quickstart in anthropics/claude-quickstarts, or looking for its mental model, gotchas and setup checklist, will find them in `skill.md`. The code that delivers replies is elsewhere. An incoming webhook passes through `beta.webhooks.unwrap`, is filtered by metadata, and leads to a `chat.postMessage` call to Slack. That sequence is implemented in `src/managed-agents-webhook.ts`.